**Why the baseline is not rerun each round**

If round one and round five of a prompt-tuning effort compare a Claude app against different baseline outputs, their win rates measure different things, and nothing signals the shift. To prevent this while hillclimbing (iterating on variants) with a pairwise judge, write the baseline's outputs to disk a single time and judge the fresh output of every later variant against those files. A layout such as `baseline/ref/<id>.html` works. These saved, never regenerated artifacts are the frozen reference.